**When the spawn-runner hook keeps failing**

*Our Claude Code orchestrator launches runners through a hook, and I'd love a heads-up if that hook starts breaking. What do people use?*

The sample rule for this is `ClaudeOrchestratorSpawnHookFailing`. It applies to the orchestrator, which starts runners as sessions queue in a Claude Code self-hosted environment (public beta on Team and Enterprise plans), and warns on more than 3 `spawn-runner` hook failures in 5 minutes:

```yaml
- alert: ClaudeOrchestratorSpawnHookFailing
  expr: sum by (pod) (increase(claude_code_self_hosted_orchestrator_spawn_hooks_total{result!="ok"}[5m])) > 3
  for: 5m
  labels: {severity: warning}
```

Hook outcomes are labeled `ok`, `retryable` or `non_retryable`, so `result!="ok"` counts both kinds of failure, summed per orchestrator pod. The condition must hold for 5 minutes. Treat the `3` as a starting value and tune it for your fleet size.